# Troubleshooting: a plugin is missing from a Claude Code CI run

**Symptom.** A `claude -p` job behaves as if a plugin named in `enabledPlugins` weren't there.

**See what loaded.** Run `claude -p` with `--output-format stream-json --verbose` and read the `init` event. Its `plugins` field lists the loaded plugins. On a workstation, the equivalent check is to start Claude Code and run `/plugin`, which lists the marketplace and its plugins.

**Cause 1: the install hadn't finished.** In `-p` and CI runs, Claude Code applies the managed `extraKnownMarketplaces` and `enabledPlugins` keys at session start but installs marketplaces and plugins in the background, so the first turn can begin without them. Set `CLAUDE_CODE_SYNC_PLUGIN_INSTALL=1`, and the run holds its first query until the install is done.

**Cause 2: the folder isn't trusted.** This applies when the keys come from a repository's `.claude/settings.json`. Claude Code applies that file's `enabledPlugins` in both interactive and `-p` sessions, whereas its `extraKnownMarketplaces`, the key that registers a plugin catalog, works only in a trusted folder. An interactive user grants trust through the workspace trust dialog. For a `-p` run, trust must have been accepted interactively beforehand, or the folder's `hasTrustDialogAccepted` flag must be set in `~/.claude.json`. No message appears when the entries are ignored.

**Cause 3: git can't read a private marketplace.** CI/CD environments need a git credential helper configured before plugins install from private repositories. On GitHub Actions, export a token that has read access to the marketplace repository as `GH_TOKEN`, then run:

```bash
gh auth setup-git
```

The default workflow token reaches only the workflow's own repository. A private marketplace kept in a different repository calls for a personal access token or an app token.